**Resumable Messages: what to keep for a later resume**

Resumable Messages (Claude API, beta) allow a paused assistant turn to be continued in a later request. For that to work, the application keeps four things:

- the request
- the complete content blocks of the turn
- the latest `container` ID, if a response returned one
- the last resumption token

Incomplete text is worth keeping as well, in case the turn has to continue without a token.